`@claude review` is a comment command for Code Review, the Claude feature that reviews GitHub pull requests on Team and Enterprise plans. Posting it on a pull request starts a review, but only when the commenter has write access to the repository.

```
@claude review
```

The command works for such a person whichever setting the repository has for when reviews run.